Three kinds of knowledge sit tangled in the prompt of a brewery's batch-log assistant: advice on describing off-flavors, the arithmetic for alcohol content, and a table of hop varieties. The developer wants the arithmetic to come out the same way every time, while the tasting advice stays adaptable.

Agent Skills on Claude Platform let her split these up, because each type of content bundled in a Skill directory has its own strength. Instructions, written in Markdown, are for flexible guidance, which suits the off-flavor advice. Code is for reliability: a script that Claude runs using bash gives a deterministic operation, so the alcohol calculation belongs in one. Resources are for factual lookup, which is the job of the hop table.

She references each file from the Skill's main file, `SKILL.md`, and a supported model such as `claude-opus-4-8` accesses it only when referenced.